**Decision guide: which PDF tool suits which job**

The pdf skill in Anthropic's anthropics/skills repository gives performance advice in its advanced reference, REFERENCE.md. A skill is a folder of instructions, scripts and resources that Claude loads dynamically for specialized tasks. The recommendations below are the reference's own, arranged by the job at hand.

**If you need plain text,** use the command-line tool `pdftotext`, which the reference calls the fastest for that purpose.

**If the content is tables or structured data,** turn to the Python library pdfplumber.

**If the document is very large and you need its text,** avoid `pypdf.extract_text()`.

**If you need the images,** prefer `pdfimages`, described as much faster than rendering pages. It is also listed as the fastest method of extracting figures, with this command taking all images at original quality:

```bash
pdfimages -all document.pdf images/img
```

On resolution, the advice depends on the purpose: low resolution serves for previews, and high resolution is for final output.

**If you are filling a form,** consider pdf-lib, a JavaScript library for creating and modifying PDFs. According to the reference it maintains form structure better than most alternatives. Validate the form fields in advance, before processing begins.

**If the file itself is large,** three measures apply. Use streaming approaches so that the entire PDF is not loaded into memory. Split the file with `qpdf --split-pages`. Process pages one at a time with pypdfium2, a Python binding for Chromium's PDF library, PDFium.